# How to prepare an agent to review hundreds of documents with dynamic workflows

A review of hundreds of documents can be too large for one conversation. Claude Managed Agents handles such tasks with dynamic workflows, a feature that lets an agent write a workflow and start a run of it. A workflow is a program that runs many agents and combines what they return, and a workflow run is one execution of that program.

1. **Pick a platform.** The Managed Agents API offers dynamic workflows on the Claude API, on Claude Platform on AWS, and on Claude Models on Google Cloud (Anthropic managed). All three have the feature in beta, for all models.
2. **Pick a model.** The choice does not change the feature's release status, because dynamic workflows are in beta on every model. An agent on `claude-opus-5-6` and an agent on `claude-haiku-5-5` both use a beta feature.
3. **Send the beta header.** The required value is `managed-agents-2026-04-01`. A beta header is how Claude Platform gives access to experimental features and new model capabilities before they become part of the standard API.
4. **Turn the feature on.** Use the `workflows` setting in the agent's `multiagent` block. In the C# and Go SDKs, the names are `Workflows` and `Multiagent`. The same setting turns the feature off.
5. **Describe the work, then follow it.** The agent on the session's primary thread writes the workflow and starts the run. The server executes it in the background, creating session threads for its agents as they are needed, and you follow the run on the session's event stream.

Steps 3 and 4 are separate. The header grants access to the beta, and the setting controls whether a particular agent can write workflows.